To trim noisy output, a developer of a bird-identification chat app proposes dropping message IDs from the application logs. Nobody reads them, he argues.

They matter when a flagged message has to be investigated. The Safety Cases API can't always supply a message's text, and your own logs are the fallback in two situations.

The first is a message read (a request to read a flagged message) that returns no content. `details.content` is `null`, and `details.content_unavailable_reason.type` is `not_captured` or `stored_copy_unavailable`.

The second is a message that you still can't read and that has no Transcript. A workspace with a Case bucket may hold the message's Transcript there, but if none exists, the logs are what remains.

The app should keep logging message IDs so that the team can find the message in its own records. The Safety Case still needs a response within its 7 days.